**My `~/.claude.json` got mangled. What will Claude Code do about it, and does a scripted `claude -p` run behave the same as the normal terminal session?**

They behave differently. When `~/.claude.json` can't be parsed, an interactive Claude Code session asks what you want: exit and fix the file, reset to the default configuration, or restore a backup, which is offered if Claude Code finds a usable one. A `claude -p` run exits by default, so your script stops at that point.

There is a third situation. If the file is blank and no backup exists to restore, Claude Code starts with default settings.

Claude Code calls this problem a Configuration error, and it copies the broken file to `~/.claude/backups/.claude.json.corrupted.<timestamp>`.